The Ex Parte connector, which brings U.S. patent-litigation research into Claude for Ex Parte Enterprise users, has nine listing tools, each with a name beginning `list_`. In alphabetical order they are `list_bookmarks`, `list_case_dockets`, `list_entity_analytics`, `list_entity_cases`, `list_itc_attachments`, `list_law_firm_attorneys`, `list_patent_records`, `list_recent_cases` and `list_reports`.